Kwame works in a large monorepo where a scanning tool on an MCP server checks Claude Code's tool calls before they run. One afternoon a call is refused with an error saying the tool "gave no answer that could be read, because a message from the server was too large". A teammate, who runs the same scan after edits, sees a similar error but nothing stops.

Both are using `mcp_tool` hooks, which call an MCP server's tool on an event. When the answer is too large for Claude Code to read, the hook gives no verdict and reports either that message or one saying the tool "answered without its text". The event determines the consequence. On `PreToolUse`, Kwame's case, Claude Code refuses the tool call being checked. On other events such as `UserPromptSubmit`, `PostToolUse`, and `Stop`, the error is non-blocking, which explains his teammate's experience.